**Q: For an audit of old dependencies I need dates: when did the Anthropic Python client get close handlers, instance-level constants and logging?**

Each came in its own 2023 release of the Anthropic Python SDK (anthropic-sdk-python). Client close handlers were added first, in version 0.3.7 on 2023-07-29. Three days later, version 0.3.8 (2023-08-01) added constants to client instances as well. The logging setup was the latest of the three and arrived in version 0.4.0, released on 2023-10-13. For your audit, a pin at 0.3.5 (2023-07-19) predates all three features, a pin from 0.3.8 through 0.3.14 has the close handlers and instance constants without the logging setup, and 0.4.0 was the first release that followed all three additions.